**Six event-level reports in Zoom Events**

Chat transcripts, a custom report, event attendance, session attendance, survey results and event registrations can each be fetched for a Zoom event with a GET request. Their operation IDs, in that order, are `ChatTranscriptsReport`, `getCustomEventReport`, `EventAttendanceReport`, `SessionAttendanceReport`, `EventSurveyReportApi` and `EventRegistrationsReport`. These six make up most of the seven GET operations that the Zoom plugin for Claude lists under the Zoom Events API's Reports tag.

```
GET /zoom_events/events/{eventId}/reports/chat_transcripts
GET /zoom_events/events/{eventId}/reports/custom_reports/{customReportId}
GET /zoom_events/events/{eventId}/reports/event_attendance
GET /zoom_events/events/{eventId}/reports/sessions/{sessionId}/attendance
GET /zoom_events/events/{eventId}/reports/survey
GET /zoom_events/events/{eventId}/reports/ticket_registration
```